`ClearAt`, the beta enum for a message's clear-at field, has a new parent class in the Claude API SDKs for API version `2026-10-21`. It moved from the general beta message type to the beta system message class. In the PHP SDK, `BetaMessageParam\ClearAt` is now `BetaSystemMessageParam\ClearAt`. In Ruby SDK v2, `BetaMessageParam::ClearAt` is removed and `BetaSystemMessageParam::ClearAt` replaces it, under `Anthropic::Beta`.